An administrator edits the settings document that controls the Claude add-ins in Office, and afterwards a warning shows up at the company's collector. He is surprised to recognize one of his own configuration values inside it, since the other entries hold only codes and numbers.

This is an exception in Claude for M365 diagnostic log records, the entries that the add-in sends to a custom OpenTelemetry collector when it logs a warning or an error. Six attributes add detail to some messages: `reason`, `outcome`, `kind`, `attempts`, `count`, and `cap`. Most of the time they hold a fixed code or a count, and a few hold a short phrase from the add-in's code. When the add-in could not read a settings document, however, `reason` can quote a value from that document. He should expect that settings values may reach the log store this way.